**As far as I know, Claude Code can only spin up subagents one task at a time, and I have a job that needs a whole crowd of them. Am I stuck?**

No, Claude Code has a feature for this called dynamic workflows. A dynamic workflow runs many subagents from one script. Claude writes that script, and the workflow returns a single result when the work is done.

A subagent, for reference, is an agent that runs its own loop in an isolated context, separate from your main session, and reports back with a summary. Spawning one is a way to offload a piece of work. When the job calls for many subagents driven together, the dynamic workflow is the extension to look at. It has its own guide with setup instructions, examples and configuration options.